The smb-onboard skill in Anthropic's Small Business plugin limits how much of a business owner's website Claude fetches during onboarding. Its website-research reference names the homepage, plus whichever of these pages exist and are linked from the homepage: about, services or products, pricing, locations, and contact. Three or four pages in total is described as enough, and the step is explicitly not a full site crawl.